A portfolio manager opens a colleague's forecast workbook and wants to try a different growth rate. He cannot tell which cells are safe to type over and which hold calculations.

A model built under Task 2 (Financial Modeling) of the initiating-coverage skill, from Anthropic's anthropics/financial-services repository, answers that through text color. The skill describes its scheme as industry standard:

- Blue text marks hardcoded inputs that the user can change.
- Black text marks formulas and calculations.
- Green text marks links to other sheets.
- Red text marks errors or flags, which should be resolved.

To test his growth rate, the manager looks for the blue figure and changes that one. Black cells are formulas and green cells draw on another sheet, so neither is the place to type. Any red text tells him that a problem is still open in the model.